**Did the row get written? Do the tests pass?**

For a Claude agent that acts on an environment, the result of the work is in the environment, not in the conversation. An eval therefore gives each case its own throwaway checkout, container or workspace and lets code examine it afterward. The code looks for passing hidden tests, a diff that applies and stays within the intended files, clean lint and type checks, the expected file, row or API effect, untouched off-limits areas and a step count inside the budget. This end-state check is the main grader for coding and tool-using agents.